**Worked Example: A Monday Operating Pack from report-builder**

The output template of the report-builder skill, in Anthropic's small-business plugin, illustrates its chat summary format with this sample report:

```
## Monday operating pack — week of Jul 20

Portland is the only location below last year, and it's the reason total sales are flat.

**Sales** — USD 43,200, up 2% vs. same week last year
**AR past 30 days** — USD 18,400 across 6 invoices
**Labor** — 31% of revenue, up from 28%

### What stands out

- Portland did USD 6,100, down 22% year over year. Every other location is up.
- Labor crossed 30% for the first time in nine weeks, driven by overtime at Salem.
- Acme Corp is USD 4,200 and 47 days past due, with no payment since May 12.

### Worth a look

- Portland's drop is four weeks running now, not a one-week blip. Worth a look at
  staffing or local competition before it becomes the quarter's story.

Workbook attached. Tabs: summary, sales by location, AR aging, labor detail, raw data.
```

Each part follows the prescribed format. The heading pairs the report name with the period, and the single sentence under it carries the most important message. Bolded metrics follow, which the format asks to show with a value and a change against a comparison. AR stands for accounts receivable.

"What stands out" contains three bullets, which is the maximum allowed. The template's reasoning is that "a summary with nine bullets is a table with extra steps." Every bullet names a specific record or group (Portland, labor at Salem, Acme Corp) and attaches a number, as the template requires of findings.

"Worth a look" is reserved for matters needing a decision, with a suggested next step. Across the summary, Portland is named, its figure is given, the trend is dated at four weeks, and staffing or local competition is proposed for review. A line like "Sales were mixed", the template observes, would have said nothing. The closing line lists the workbook's tabs.